A freelance event planner has used Claude to put together a small website and a booking assistant, and now she wants to know where such things can be put online without her having to run servers. Browsing the Claude Marketplace, she finds Vercel listed under the heading "Agentic Infrastructure | Powered by Claude". The listing's one-line description reads: "Deploy AI agents, apps, and websites in seconds with security and governance." That covers both halves of her project, since the website and the agent fall among the three kinds of things named. The listing has a "Request to buy" option, and it describes Vercel as agentic infrastructure for every AI agent, app, and website.